**The Adversarial Brief in the math-olympiad skill**

The Adversarial Brief is a template in §7 of `references/adversarial_prompts.md`, used by the math-olympiad skill in anthropics/claude-plugins-official. The reviser agent, which repairs proofs, gets this stronger brief if verifier pattern #40 fired, the check for a one-line proof that is too clean. The brief presents a 2×2 counterexample to the general lemma and forces a binary choice: find what is special about this case, or find where the proof breaks. The reviser can't return "looks fine."